**Q: The AI gave me a long rundown of regulations for my shop. How much of it do I pick out to check, and against what?**

In its policy and legislation tracking exercise, Claude Academy's AI Fluency for Small Businesses course advises identifying at least two claims in the response that need verification. Two is the minimum, so flag more when the response calls for it. Check them against official sources, such as government websites, regulatory bodies or industry associations.

This step is part of Discernment, the course's term for judging what the AI returned. Good candidates are specific statements, such as a regulation said to apply to your shop or a deadline the AI quoted.